**Q: A coworker told me the Verisk XactRestore plugin for Claude can search projects but has no tool for starting a new one. Is that so?**

Your coworker is mistaken. The tool list for the Verisk XactRestore plugin in the Claude marketplace includes `CreateRemodRestorationProject` alongside the search tool `SearchRemodRestorationProjects`. Those are the two project tools. Three more deal with jobs:

- `SearchRemodRestorationRoofingJobs`
- `GetRemodRestorationRoofingJobDetails`
- `GetRemodRestorationRoofingOptionDetails`

That makes five job and project tools in total. The three job tools have names beginning with Search or Get, and the only one of the five named Create is the project tool. The plugin connects Claude to Verisk's XactRestore so restoration and remodeling professionals can build estimates by describing the work.